**Q: If my laptop drops its connection while Claude Code is working on a Windows server through Claude Desktop, does the task die?**

It depends on the SSH server on the Windows machine. With Microsoft's OpenSSH Server 9.5, a task in a Claude Desktop SSH session keeps running while Desktop is disconnected. The same is true of any other SSH server that lets a program outlive the connection that started it.

Microsoft's OpenSSH Server is the one to use on a Windows remote machine, so check its version if you plan to leave long tasks running. With a different version or server, what matters is whether it allows programs to continue after their connection ends.